A first Claude API program in Rust needs two dependencies before `cargo run` can execute it. One is the async runtime Tokio, which the quickstart brings in with two features switched on, `macros` and `rt-multi-thread`. The other is the Anthropic Rust SDK itself, published as the crate named `anthropic`. Each dependency has its own Cargo command, run inside the project directory.

```bash
cargo add anthropic
cargo add tokio --features macros,rt-multi-thread
```